**`error.type` on MCP client spans**

`error.type` on a Claude API MCP client span, the OpenTelemetry span for a message sent to an MCP server, is set when the message failed. The first case that applies decides the value:

1. The server returned a JSON-RPC error: its `code`, such as `-32602`.
2. The Messages API request failed first: the request's error type.
3. A `tools/call` request or a message about it failed: `tool_error`.
4. Connecting or listing tools failed: on the Messages API, `invalid_request_error`, or `tool_error` when connecting for a tool use; on Managed Agents, `mcp_authentication_failed_error` if authentication failed, otherwise `mcp_connection_failed_error`.